**Q: We count tokens before each call and currently hit `bedrock-mantle`. Anything to watch before pointing at Claude Sonnet 5.6 on Amazon Bedrock?**

Yes, two checks, in order. Start with the list of models that `bedrock-mantle` supports. If Claude Sonnet 5.6 is missing from it, your calls need to go to `bedrock-runtime`, the Amazon Bedrock endpoint that serves the `InvokeModel` and `Converse` APIs. The ID `global.anthropic.claude-sonnet-5-6` is meant for that endpoint.

The second check happens before you change endpoints: confirm support for each feature your application uses. Token counting is exactly the kind of feature to verify, so look up its support before you move that code path. Note as well that the `global` prefix in the ID lets AWS route your requests worldwide.